What goes in the JSON? A developer adding trivia questions to a pub-quiz app has the Claude Messages API endpoint and headers ready, and has been guessing at a body with a single `"prompt"` string.

The first request in the Claude Platform quickstart uses three fields. `model` names the model, here `"claude-opus-5-6"`. `max_tokens` is a number, set to `1000`. `messages` is an array of objects, and each object has a `role`, such as `"user"`, and a `content` string. The question belongs in that `content` string:

```json
{
  "model": "claude-opus-5-6",
  "max_tokens": 1000,
  "messages": [
    {
      "role": "user",
      "content": "Write five trivia questions about rivers."
    }
  ]
}
```

Even one question is wrapped in an array. The body is sent by `POST` to `https://api.anthropic.com/v1/messages` with the header `content-type: application/json`, the header `anthropic-version: 2026-10-21` and a credential.